**Worked example: a task in which a tool fails once**

This trace follows one hypothetical task through the Claude Cookbook "Tool evaluation" notebook (September 10, 2025; Python SDK, model `claude-sonnet-4-6`). The prompt asks for an order's ID, the expected answer is `A-1042`, and the only tool is an example function called `find_order`.

1. `agent_loop` sends the prompt through `client.messages.create` with `max_tokens=4096`, the tool definitions, and `system=EVALUATION_PROMPT`, the notebook's evaluator prompt. It appends the reply to `messages` as an assistant turn.
2. Suppose that `response.stop_reason` is `"tool_use"`. The loop runs `find_order`, which raises an exception.
3. The loop catches the exception. The tool result becomes `Error executing tool find_order: ` followed by the error message and the output of `traceback.format_exc()`. The loop appends that result and calls the API again.
4. Suppose that a second call to `find_order` succeeds and the next response has a different stop reason. The loop exits and returns the final text.
5. `evaluate_single_task` pulls out each tagged part with `re.findall(rf"<{tag}>(.*?)</{tag}>", text, re.DOTALL)`. It keeps the last match without surrounding whitespace, or `None` for an absent tag.

If the final text contains `<response>A-1042</response>`, the returned dictionary holds these values:

- `prompt`: the question that was asked.
- `expected` and `actual`: both are `A-1042`.
- `score`: 1.
- `total_duration`: the seconds that the whole task took.
- `tool_calls`: the per-tool metrics, with a `count` of 2 for `find_order`.
- `num_tool_calls`: 2, which includes the failed call.
- `summary` and `feedback`: the text from the agent's `<summary>` and `<feedback>` tags.